At a news analytics firm that runs on Google Cloud, Bartholomew needed to read a single stored note from a memory store. He was already set up with gcloud and was unsure where the project and workspace belonged in the request.

On Google Cloud (Anthropic managed), the beta Retrieve a Memory example puts both in the URL and authenticates with a gcloud access token:

```bash
curl https://claude.googleapis.com/v1/projects/$ANTHROPIC_GOOGLE_CLOUD_PROJECT/locations/global/workspaces/$ANTHROPIC_GOOGLE_CLOUD_WORKSPACE_ID/invoke/v1/memory_stores/$MEMORY_STORE_ID/memories/$MEMORY_ID \
    -H 'anthropic-version: 2026-10-21' \
    -H 'anthropic-beta: agent-memory-2026-07-22' \
    -H "Authorization: Bearer $(gcloud auth application-default print-access-token)"
```

The host is `claude.googleapis.com`. The project follows `/projects/`, the location is `global`, and the workspace ID follows `/workspaces/`. After `/invoke` comes the usual memory path with the store ID (`memstore_...`) and memory ID (`mem_...`). Bartholomew's bearer token is produced inline by `gcloud auth application-default print-access-token`.